**When a user's grant conflicts with the organization's policy**

If a user has granted approval for an MCP tool and the organization has set a managed policy for the same tool, the organization's policy wins. On third-party (3P) deployments, Claude Desktop applies such policies in its desktop host process, so they are more than a change to what the approval prompt displays. Administrators write them in the `toolPolicy` field of each entry under `managedMcpServers`.